**My Claude agent never trims anything and just resends the complete history each time. What should I put in `remaining`?**

Nothing: leave the field out. A task budget on the Claude API (beta header `task-budgets-2026-03-13`) is an advisory token allowance for an agentic loop, and when each request carries the full uncompacted history, the server tracks the countdown itself. In Python, `type` and `total` are all you need:

```python
output_config = {
    "effort": "high",
    "task_budget": {"type": "tokens", "total": 64000},
}
```

The optional `remaining` field defaults to `total` when omitted. It becomes useful if your own code later starts compacting or rewriting the message history between requests, because the server then can't tell how much was spent on the removed messages.